If agent toolset calls in Claude Managed Agents (beta) never stop for approval, check whether the toolset was declared with no policy, as in this Python snippet:

```python
tools = [
    {"type": "agent_toolset_20260401"},
]
```

The declaration is accepted, and the toolset is enabled under `always_allow`, which applies no check. On Amazon Bedrock the outcome changes to the server-evaluated `auto` policy, or to `always_ask` (each call waits for approval) where `auto` isn't available. The optional field left out here, which would hold a permission policy, is `default_config`.